# Design note: threads and shared state in instant compaction

`InstantCompactingChatSession`, a Python class in the Claude Cookbook's session memory compaction recipe, summarizes a Claude conversation on a background thread and swaps that summary (the session memory) in when the context is full. Four choices coordinate the chat thread and the background thread.

**One worker, working from a copy.** A new update is skipped while another is running.

```python
if self._update_thread is not None and self._update_thread.is_alive():
    return
messages_snapshot = self.messages.copy()
snapshot_index = len(messages_snapshot)
current_tokens = self.current_context_window_tokens
self._update_thread = threading.Thread(
    target=self._background_memory_update,
    args=(messages_snapshot, snapshot_index, current_tokens),
    daemon=True,
)
self._update_thread.start()
```

Because the thread is a daemon, background work does not prevent program exit.

**Short lock holds.** `_background_memory_update` takes a `threading.Lock` twice. The first hold reads the current memory and `last_summarized_index`. The second writes `session_memory`, `last_summarized_index`, `tokens_at_last_update` and `last_update_time`. The API call happens between the two, with the lock released. An update with no new messages returns early, and exceptions are caught and printed.

**A locked swap.** Holding the same lock, `compact()` rebuilds the history as one user message carrying the memory, followed by `self.messages[self.last_summarized_index :]`, the messages that no summary covers yet. It sets `last_summarized_index` to 1, the position just after the summary message.

**A bounded wait.** When `compact()` finds `session_memory` still `None`, it calls `self._update_thread.join(timeout=30.0)` if a worker is alive, which waits at most 30 seconds. Should the memory remain missing, `compact()` creates it synchronously, and that compaction is not instant.